**Why Update Project Tags can return 404**

A `404` from the Claude Admin API's Update Project Tags endpoint has two causes worth checking. The organization may lack access to project tags, which are in beta for eligible Claude Enterprise organizations. Or the request may be missing its required beta header. Callers using the SDKs or the `ant` CLI get the header sent for them, while a hand-built HTTP call such as curl must set it explicitly as `anthropic-beta: ce-project-tags-2026-10-09`.